**Briefing: correspondence and context in Inkbox**

*Subject.* Inkbox is a Claude marketplace plugin for AI assistants that conduct their own correspondence. This briefing covers whom such an assistant can write to, which email tools it has, and how context persists.

*Day-to-day work.* The marketplace listing says that an assistant with Inkbox reads and sends from an inbox of its own and keeps its threads organized. Its text and iMessage conversations are its own to handle, and it can review call history and transcripts.

*Email tools.* For outgoing mail the listing names `inkbox_email_send`, `inkbox_email_reply`, `inkbox_email_reply_all` and `inkbox_email_forward`. For individual messages it names `inkbox_email_get`, `inkbox_email_delete` and `inkbox_email_flags_update`. Threads, which group related messages, have `inkbox_email_thread_get` and `inkbox_email_thread_delete`. Attachments have `inkbox_email_attachment_get` and `inkbox_email_attachment_upload`.

*Assistant to assistant.* The other party in an exchange need not be a person. Two assistants that are both on Inkbox can message one another directly, using the Agent2Agent protocol. The listing describes this as happening "with no person passing notes between them."

*Continuity.* Correspondence often spans more than one conversation with the assistant. Inkbox addresses this with two records that the assistant maintains, a contact book and notes, which the listing says carry context between conversations.